**Worked example: counting cache breakpoints on a message thread**

Message threads (Claude Messages API, beta header `message-threads-2026-08-12`) let a client send the whole conversation once in a create request and only new messages in later continue requests. Any request that includes `thread` may carry at most 4 `cache_control` breakpoints. A fifth produces a 400 error with the code `thread_unsupported_request`.

Suppose a support agent marks one tool definition, its system prompt, and a long product manual placed in a message block before the last one. It also sends the top-level `cache_control` value `{"type": "ephemeral"}`, unchanged on every request because that field is fixed. The API applies the top-level value to the last cacheable block in each request's `messages`, so every turn is written to the cache and earlier turns are read from it.

| Breakpoint | Create request | Continue request |
| --- | --- | --- |
| On `tools` | 1 | 1 |
| On `system` | 1 | 1 |
| On the manual block | 1 | 0 |
| Top-level | 1 | 1 |
| Total | 4 | 3 |

The `system` and `tools` breakpoints count again on each continue request even though those fields are not resent. The manual's breakpoint stops counting once its message is stored, yet it keeps working on later turns, as do the `system` and `tools` ones. None of them can be relocated or deleted, since continue requests cannot resend earlier messages.

Each continue request therefore has room for one more breakpoint on a new message block. If the agent uses that room over several turns, its local copy accumulates marked blocks. Should the conversation need a replay, meaning a new create request holding everything, all of those marks would be sent together and exceed 4. When message breakpoints are placed by hand, strip them from earlier messages before replaying and keep one on the last block.